**Checking that a saved skill reproduces your deck**

To learn whether a newly saved skill repeats your process faithfully, have Claude build the quarter you already finished and set the new deck beside the original. Do this one time, in a fresh chat inside the same project, which holds the files and instructions the deck relies on. Skills are stored task instructions, and Claude runs one when you type a slash followed by its name. For a skill called territory-review, both the trial and next quarter's real run begin with `/territory-review`.